**Q: Why does `left_mouse_down` have no coordinates in Claude's computer use toolset? Where am I supposed to press?**

Press wherever the cursor already is. In `computer_toolset_20260801`, `left_mouse_down` and `left_mouse_up` take empty input and press or release the left button at the current position. The cursor gets there first through `mouse_move`, which takes `coordinate: [x, y]`, moves without clicking and also serves for hovering.

That pair exists for drags that `left_click_drag` can't express. An ordinary drag is one call that presses at `start_coordinate`, drags to `coordinate` and releases, with optional modifier keys in `text`:

```json
{
  "type": "tool_use",
  "id": "toolu_01Ed6j9VnA3yPw5rB8cQ2gSe",
  "name": "left_click_drag",
  "toolset_name": "computer",
  "input": { "start_coordinate": [200, 300], "coordinate": [600, 300] }
}
```